Running sessions in parallel on one self-hosted host works against you when they share a filesystem and a memory store path. In Claude Managed Agents (beta), such sessions have to be isolated from each other before they can run at the same time. Without that isolation, the worker for the later session finds the path occupied and logs `something already exists at the memory store's path`.